**Five gibibytes twice, and a single CPU**

Memory and disk share the same figure in Claude's sandbox: RAM is 5 GiB, and workspace storage is another 5 GiB. Processing happens on 1 CPU. A developer judging whether a simulation or a file conversion suits this environment should also know that scripts run under Python 3.11 on Linux, with x86_64 (AMD64) as the architecture. These values describe the container used by the code execution tool of the Claude API.